Mounted memory stores, which appear under `/mnt/memory/` in Claude Managed Agents (beta), fall outside the memory store errors for `limited` cloud sandboxes. Those errors concern Claude API calls only, such as a request that creates or deletes a memory. The agent can go on reading and writing files in a mounted store. What it may do in each store is set by that store's access mode.